**Q: My MCPB bundle installs fine, but the manifest is pretty bare. What else can I add, like a nicer name or links?**

Schema v0.4 for MCPB (packaged local stdio MCP servers) allows many optional top-level fields. `display_name` gives a human-friendly name and falls back to `name` when absent. `long_description` is Markdown shown on the detail page. `icon` or `icons` points to icon files in the bundle, and `screenshots` is an array of image paths. Four fields take URLs: `homepage`, `repository`, `documentation` and `support`, and `privacy_policies` holds URLs too. `license` is an SPDX identifier, `keywords` is a string array used for search, and `localization` carries i18n bundles. `user_config` (install-time settings) and `compatibility` (host, platform and runtime requirements) are also optional.